An incoming camera control request in the Zoom Video SDK for Linux is passed as a user, a `ZoomVideoSDKCameraControlRequestType` and an `IZoomVideoSDKCameraControlRequestHandler*`, in `onCameraControlRequestReceived`. The outcome of a request is a boolean in `onCameraControlRequestResult(IZoomVideoSDKUser* pUser, bool isApproved)`. Multi-camera stream status changes go to `onMultiCameraStreamStatusChanged`, whose last argument is an `IZoomVideoSDKRawDataPipe*`, the video/share raw data pipe. In the Zoom plugin's Linux API reference in anthropics/knowledge-work-plugins, the three are methods of the callback interface `IZoomVideoSDKDelegate`.

```cpp
virtual void onMultiCameraStreamStatusChanged(ZoomVideoSDKMultiCameraStreamStatus status,
                                             IZoomVideoSDKUser* pUser,
                                             IZoomVideoSDKRawDataPipe* pVideoPipe) = 0;
```